The same input always generating the same output, a property called idempotence, is a design goal for workflows that span both deterministic and nondeterministic stages in one Claude-based finance platform. Such workflows include reconciling a segment revenue waterfall across reporting period changes and calculating enterprise value where the capital structure is complex, with preferred shares, convertibles and minority interests. The startup Kepler handles these common workflows with recurring, customizable skills that it built to coordinate the two kinds of stage.